Million-line codebases and complex microservices architectures called for indexing that was fast, deep and able to span multiple repositories. Sophisticated enterprise code that was beyond simpler models called for elite large language models at an efficient cost. Both needs appear in Anthropic's case study as requirements for the enterprise AI coding platform planned by Zencoder, the software engineering agent company founded by Andrew Filev.